**What dimensions can I break my Claude spend down by? Model, key, person?**

Anthropic's Usage and Cost Analytics API, in beta since October 29, 2026, lets you filter and group token usage and cost by four things: the model, the workspace, the API key, and the user or service account behind each request. The API key option has a condition, since it is available only for Claude Console organizations. A Claude Enterprise organization can still filter and group by model, workspace, and the user or service account that made the request. To see which person or automated account drove usage, group by that user or service account.